Before an insurance brokerage adds anything to Claude, its IT administrator, Gareth, writes down what the add-on contains and which outside address it talks to. The sales team has asked for help with their GoHighLevel deals, so he needs that inventory.

The Sales Pipeline for GoHighLevel plugin from MakeBox has one connector and six skills. The connector, Makebox Ghl, connects to `mcp.makebox.ai`. Each skill covers one kind of request:

- `find-stuck-deals` finds deals that have sat in one stage too long.
- `forecast-sales` estimates which deals may close in a period and for how much.
- `more-gohighlevel-tools` reads or changes parts of GoHighLevel other than deals.
- `plan-next-step` names the next step for one deal.
- `show-pipeline-board` displays the pipeline as a board.
- `update-deals` changes or adds deals, each after approval.

Gareth records the one address and those six names.